# US federal overlays compared: the privacy-legal triage checklist

Anthropic's claude-for-legal repository includes a privacy-legal plugin whose `use-case-triage` skill classifies data processing activities by the kind of privacy assessment they need. Step 3 of that skill, the mandatory assessment check, opens with the "activity-based federal overlay" question: does the processing touch a federally regulated category of data? Claude is told to ask this before researching any regime-specific trigger. The skill's reasoning is that when such data is involved, the federal regime rather than state privacy law is usually the controlling framework, and triage should surface that early.

The table gives each regime as the skill describes it.

| Regime | Data and parties covered | What it imposes |
|---|---|---|
| GLBA / Reg P | Financial account data or "nonpublic personal information" (NPI) about consumers; applies to financial institutions and their non-affiliated third parties | Substantive restrictions on sharing NPI for marketing, separate from and on top of any state privacy-law exemption |
| HIPAA Privacy / Security Rules | Protected health information held by a covered entity or business associate | Substantive restrictions on use and disclosure; breach notification at 500+ records; a BAA (business associate agreement) for any vendor |
| FERPA | Education records held by a school or a service provider acting for a school | Consent requirements for disclosure, with directory-information carve-outs |
| COPPA | Data from children under 13, collected by an operator of an online service directed to children or with actual knowledge | Parental consent, notice, deletion rights, strict limits on retention and sharing |

Four more sectoral regimes appear as examples, each tied to a subject: VPPA to video-viewing records, CPNI to carrier data, DPPA to DMV records, and TCPA to SMS/call consent.

A yes to any item means Claude must research and cite the specific provision before continuing the triage.